The conference ran from Friday morning to Sunday night, and the organizers now want to see what their room-scheduling agent wrote down during those three days only. Months of earlier planning edits are noise.

A Claude Managed Agents memory store (public beta) records each mutation as a memory version, an immutable snapshot. The `memory_versions.list` method accepts two time filters: `created_at_gte` sets the lower bound and `created_at_lte` sets the upper bound. Either can be passed alone, or both together for a closed window. In the Python SDK:

```python
for v in client.beta.memory_stores.memory_versions.list(
    store.id,
    created_at_gte=window_start,
    created_at_lte=window_end,
):
    print(f"{v.id}: {v.operation}")
```

The listing is paginated and returns the newest versions first, so Sunday night's changes appear ahead of Friday's. It contains metadata only by default; add `view="full"` to include `content`.